**Why an old word-count check lets too much through**

A true-crime podcast's research tool accepts case files of up to 750,000 words, a limit someone derived for a 1M-token model that predates Claude Opus 4.7. After a move to Claude Opus 5.6, a 650,000-word bundle passes the check but no longer fits.

The context window of Claude Opus 5.6 is 1M tokens, but a token count holds a different amount of text depending on the tokenizer, the component that splits text into tokens. On the current tokenizer, introduced with Claude Opus 4.7, 1M tokens is roughly 555k words or 2.5M Unicode characters. Models before it fit about 750k words in 1M tokens. The rule of thumb that 200k tokens is roughly 150k words works out to that same higher ratio.

The developer should lower the upload check to about 555k words or 2.5M characters and treat both figures as approximate.